The Token Counting API, Models API, Org Management API, Compliance API and Computer Use are Eligible Services under Anthropic's Business Associate Agreement (BAA) when they are used on a HIPAA-ready API organization on Claude Platform, Anthropic's first-party API. Their coverage has a date condition: it holds under versions of the BAA accepted after 4/1/26.